**Connecting an agent to databases, APIs and other services**

Real-world agents often have to interact with systems outside themselves: a database, an API, a file system or some specialized service. An open-source standard exists for AI-tool integrations of this kind, and it makes the link between an agent and such systems easy to set up. That standard is the Model Context Protocol, abbreviated MCP. A developer building with the Claude Agent SDK uses it by attaching MCP servers to the agent, such as one for Git or one for GitHub.